**Q: I'm new to Claude Managed Agents. Once I have a session, how do I pass things to it and see what's happening in it?**

You work with events. The beta Claude Managed Agents session Events API has three endpoints, and each takes the session's ID in the path as `{session_id}`:

```
GET  /v1/sessions/{session_id}/events          List Events
POST /v1/sessions/{session_id}/events          Send Events
GET  /v1/sessions/{session_id}/events/stream   Stream Events
```

List Events and Send Events share a path and differ only by HTTP method: `GET` lists a session's events, and `POST` sends events to it. Stream Events is also a `GET` request, but its path has `/stream` appended.